**Empty progress update block even though I asked for text. What should I render?**

Render nothing. A progress update is the note Claude writes as a `thinking` block before a tool call, on supported models such as Claude Opus 5.6 (beta on the Claude API). That block can come back empty under any `display` value. Empty blocks are what the default `"omitted"` gives you, but they can also occur with `"updates"`, `"summarized"` or `"titles"`.

Choosing `display: "updates"` with the `thinking-display-updates-2026-08-18` beta is therefore no guarantee that each update has text. Check the block's `thinking` field before drawing a status line, and skip the block when the string is empty.